Before harvest starts, a vineyard's operations developer wants an assistant that rewrites picking schedules and sensor scripts on the office machine. The owner asks what the software team will be on the hook for once Claude can change those files.

Claude's text editor tool, offered through the Messages API on Claude Platform, is client-side and runs in the developer's environment. That leaves four duties with the application:

1. **Security.** The tool reaches the local filesystem, so the code around it needs proper security measures.
2. **Backup.** Important files are always copied before any edit is allowed.
3. **Validation.** Every input from Claude is checked so that nothing changes unintentionally.
4. **Unique matching.** A `str_replace` command, which swaps one string for another, must match exactly one location, or the wrong row of a schedule could change.

For the vineyard, the last duty means counting matches before writing anything.